`cache_control` is the field that enables prompt caching on a block, and it can be attached to tool results produced through the beta tool runner in the Claude SDKs. A typical value looks like this:

```json
{"type": "ephemeral"}
```

The setting is particularly useful when a tool hands back a large amount of data that should be cached for subsequent API calls. Document search results are a representative case. The tool runner is the SDK helper that executes tools when Claude calls them and manages the conversation state.